**Chat, video and scheduled callback: service protocols in the Zoom Contact Center iOS SDK**

Chat, video and scheduled callback each appear in the name of a service protocol in the Zoom Contact Center iOS SDK, and a fourth protocol carries no such word in its name. The count of four comes from the iOS reference map of the partner-built Zoom plugin for Claude, found in Anthropic's knowledge-work-plugins repository. The three with a descriptive word are `ZoomCCChatService`, `ZoomCCVideoService` and `ZoomCCScheduledCallbackService`, and the remaining one is `ZoomCCService`.

```
ZoomCCService
ZoomCCChatService
ZoomCCVideoService
ZoomCCScheduledCallbackService
```